A museum-guide app answers members' questions about exhibits using the Claude API. The curators would like to see what a given member asked, and the developer hopes to find it in the per-member record she created with Anthropic. She also expects that record to flag a mistyped country.

Neither expectation holds. The record is a Claude Platform user profile, created with `POST /v1/user_profiles` so that Anthropic can tell one end customer's requests from another's. It contains the details the developer sent about the member, plus any program status or enforcement status that Anthropic sets, and nothing else. Conversation content is not part of it, so the members' questions have to come from somewhere other than the profile. Anthropic also doesn't verify the details it receives, which means nobody at Anthropic confirms that a `country` of `"ES"` is accurate for that member.